A contractor is pricing an equipment-manual chatbot for a farm-machinery dealer. It runs on Claude Sonnet 5.5 and reuses the same long manual in every request, so most input is read from the prompt cache. Her rule of thumb, one tenth of the base input price, gives $60 for 300 million cached tokens.

That estimate is twice the current figure. On October 7, 2026, prompt cache reads on Claude Sonnet 5.5 dropped from $0.20 USD to $0.10 USD per million tokens, or 0.05x the base input price instead of 0.1x. The same 300 million tokens read from cache come to $30.

The rest of the quote stays as it was, since cache writes and all other prices were unchanged. If the dealer picks another model, she looks up its rate, because the price of a cache read differs by model.